**Inventory: seven environment variables behind a Python AKS pod that calls Claude**

A Python service on Azure Kubernetes Service (AKS) that authenticates to the Claude API through Entra Workload Identity reads two groups of variables.

**Three `AZURE_` variables feed the Microsoft Entra request.** The workload identity webhook injects them. `AZURE_FEDERATED_TOKEN_FILE` is the path of the Kubernetes-projected token, `AZURE_TENANT_ID` goes into the endpoint URL, and `AZURE_CLIENT_ID` is sent as `client_id`.

```python
import os
from pathlib import Path

import requests


def entra_token() -> str:
    federated_token = Path(os.environ["AZURE_FEDERATED_TOKEN_FILE"]).read_text()
    response = requests.post(
        f"https://login.microsoftonline.com/{os.environ['AZURE_TENANT_ID']}/oauth2/v2.0/token",
        data={
            "client_id": os.environ["AZURE_CLIENT_ID"],
            "grant_type": "client_credentials",
            "scope": "api://<APP_ID>/.default",
            "client_assertion_type": "urn:ietf:params:oauth:client-assertion-type:jwt-bearer",
            "client_assertion": federated_token,
        },
        timeout=5,
    )
    response.raise_for_status()
    return response.json()["access_token"]
```

`AZURE_CLIENT_ID` holds the managed identity's client ID and identifies the caller. The `<APP_ID>` in the scope is another value, the client ID of the app registration that represents the Claude API audience. Do not put either one in the other's place.

**Four `ANTHROPIC_` variables feed the Anthropic Python SDK.** They fill the arguments of `WorkloadIdentityCredentials`, a class imported from `anthropic` and passed to the client as `credentials`.

| Variable | Argument |
|---|---|
| `ANTHROPIC_FEDERATION_RULE_ID` | `federation_rule_id` |
| `ANTHROPIC_ORGANIZATION_ID` | `organization_id` |
| `ANTHROPIC_SERVICE_ACCOUNT_ID` | `service_account_id` |
| `ANTHROPIC_WORKSPACE_ID` | `workspace_id` |

```python
import anthropic
from anthropic import WorkloadIdentityCredentials

client = anthropic.Anthropic(
    credentials=WorkloadIdentityCredentials(
        identity_token_provider=entra_token,
        federation_rule_id=os.environ["ANTHROPIC_FEDERATION_RULE_ID"],
        organization_id=os.environ["ANTHROPIC_ORGANIZATION_ID"],
        service_account_id=os.environ["ANTHROPIC_SERVICE_ACCOUNT_ID"],
        workspace_id=os.environ.get("ANTHROPIC_WORKSPACE_ID"),
    ),
)
```

Only the workspace variable is read with `os.environ.get`. The fifth argument, `identity_token_provider`, comes from no variable: it is the `entra_token` function itself, passed uncalled.